**Where Claude Code records elicitation field names but not contents**

Someone looking for the complete text of an elicitation request or a hook answer will find only its mode, its action and the names of its fields. Claude Code made this change on November 17, 2026, in version 2.1.327, replacing the full contents with that shorter record. The records affected are the MCP server logs.